# The console on a self-hosted Claude Managed Agents server

A self-hosted Claude Managed Agents server answers API calls, and at that same address it also serves a webpage called the console. Through the console, a person working in a browser can create agents and run sessions, and can manage environments, credential vaults, memory stores, and skills. None of this requires an SDK or a CLI.

The name invites confusion with the Claude Console at platform.claude.com, but the two are different things. The console on your server displays only what exists on that server.

Self-hosted Claude Managed Agents is available by request: an organization that wants it contacts its Anthropic account team.

Because the console and the API share an address, finding the console is simple. When applications send their requests to `https://cma.example.com`, a user opens `https://cma.example.com/` in a browser, clicks **Continue with SSO**, and authenticates with the organization's identity provider. The server API key is not a way in, since the console doesn't accept it.

Serving the console is the default behavior. An operator who doesn't want it sets `serve` to `false` in the `console` section of the server's settings file, creating that section when it is absent:

```yaml
console:
  serve: false
```

The change takes effect after the servers are restarted. From then on the webpage is no longer served, while agents and sessions continue to work through the API.